**Server Cards as an optional MCP extension**

MCP Server Cards are static metadata documents that describe remote Model Context Protocol (MCP) servers for discovery before a connection is made. SEP-2127, the Final Extensions Track proposal created 2026-01-21, makes them optional and additive. A server that never publishes a card is unaffected: it continues to work normally through standard MCP connections and runtime discovery, and the core protocol messages and connection flows need no changes.